**Worked example: one feature through a week in Linear**

This example follows an imagined software team through a week in Linear, the product development system listed in the Claude Marketplace as "Powered by Claude." Each step uses a capability that Linear's listing describes.

*Monday.* A product manager and two engineers discuss a new search filter. The listing says that teams can turn conversations into work by creating issues, organizing projects, and updating plans without switching away from the discussion. The team creates three issues for the filter, organizes them into a project, and updates the plan while the conversation continues.

*Tuesday.* One of the three issues is well defined. For such issues, the listing describes a move from issue to implementation: start the coding work, then review the resulting changes. An engineer starts coding work on that issue and reviews what comes back.

*Wednesday.* A designer needs to know what is holding up the other two issues. According to the listing, Linear can keep everyone informed by summarizing progress, surfacing blockers, and drafting project updates, so that teammates can see what needs attention. The team uses it for a progress summary and a draft update on the filter project.

*Friday.* The product manager notices that two chores return every week: looking over newly arrived issues and writing the weekly update. Both are named in the listing, which says that recurring workflows can be automated, "from reviewing incoming issues to preparing weekly updates," to reduce routine coordination. The team automates those two workflows for the weeks ahead.